A Claude Managed Agents (beta) session can start any number of dynamic workflow runs over its life, but by default only 10 may be open at the same time. Idle runs occupy a place just as working ones do. If the agent attempts another start with 10 already open, its tool call returns an error and the server creates nothing. Your client sees this as a `workflow_run.error` event carrying `workflow_run_id: null` and `error.type: "max_workflow_runs_error"`.